A developer at a small travel agency is building a status page that colors each revision of a skill by its outcome. Before choosing colors, she needs the complete list of outcomes a revision can have.

The skill-creator plugin in Anthropic's anthropics/claude-plugins-official repository records revisions in `history.json`, the file that tracks version progression in Improve mode. Each entry in its `iterations` array has a `grading_result` field, and that field takes one of four values: "baseline", "won", "lost" or "tie". Four colors therefore cover every case. In the schema's example, v0 is marked "baseline" with an `expectation_pass_rate` of 0.65, while v1 (0.75) and v2 (0.85) are both marked "won". The example shows no "lost" or "tie" entries, but both values are defined, so her page has to handle them as well.